The Ultipa MCP (Model Context Protocol) server in the Claude marketplace includes a set of tools for creating and operating instances. They are `create_instance`, `rename_instance`, `pause_instance`, `resume_instance`, `restart_instance`, `upgrade_version`, `delete_instance` and `wait_for_instance_status`. These eight tools match the listing's statement that users can provision and operate instances through natural language.